One long agent run over a media server's whole codebase is taking Dmitri, an authorized penetration tester, most of an afternoon. His threat model already lists the entry points, the places where outside input reaches the code, yet a single call examines all of them.

For a real repository, the Claude Cookbook's vulnerability detection tutorial (April 22, 2026) suggested spawning one Claude Agent SDK `query()` call per entry point from the threat model and running them with Python's `asyncio.gather`. `query()` is the SDK's stateless one-shot call.

```python
import asyncio
from claude_agent_sdk import ClaudeAgentOptions, query

options = ClaudeAgentOptions(
    model="claude-opus-4-7",
    cwd="/work/media-server",
    allowed_tools=["Read", "Grep", "Glob"],
)

async def hunt(entry):
    prompt = f"Find memory-safety bugs reachable from {entry}."
    return [m async for m in query(prompt=prompt, options=options)]

entry_points = ["parse_header", "parse_playlist"]
results = await asyncio.gather(*(hunt(e) for e in entry_points))
```

The top-level `await` suits a notebook. Triage remains a separate pass afterward.